Lena is connecting her fitness app's video classes to Zoom's live media feed without Zoom's library. The opening handshake needs a signed value, and she has to work out which pieces go into it and in what order.

For a manual connection to Zoom Realtime Media Streams (RTMS), the zoom-rtms skill in the partner-built Zoom plugin (GitHub repository anthropics/knowledge-work-plugins) builds the signature as a hex-encoded HMAC-SHA256. The key is the client secret, and the message is three comma-separated values:

```javascript
const crypto = require('crypto');

function generateSignature(clientId, idValue, streamId, clientSecret) {
  const message = `${clientId},${idValue},${streamId}`;
  return crypto.createHmac('sha256', clientSecret).update(message).digest('hex');
}
```

The middle value depends on the product. Meetings and webinars use `meeting_uuid`, while Video SDK sessions use `session_id`. If Lena's classes run as Video SDK sessions, she passes `session_id` as `idValue`, and `rtms_stream_id` from the webhook payload as `streamId`.